**Recovering a stuck or wrong-context session in Claude Tag**

A session can get stuck, or it can hold context that shouldn't shape Claude's next reply. The remedy in Claude Tag is to replace it: the old session is archived and a new one begins. You get a confirmation when the new session is ready, or a message saying the restart couldn't complete, in which case you can try once more. Only people with the access to message that session directly can do this, which rules out anyone who can merely observe the thread. The command is `@Claude !restart`, with no words added.